Marisol, a grant writer, gets her Windows laptop back from IT. A Microsoft 365 update had emptied her Claude pane in Word, and the technician has put the earlier storage back. She opens the pane and sees her old skills and chats again.

In Claude for M365 this recovery may not last, because Office can change its storage folder again after a later update. Marisol should secure her work right away. For each conversation she needs, she uses **⋮ > Download Transcript**; that file is a record and can't be loaded back into the add-in. Where the **Skills** menu offers **Save to claude.ai**, she saves each uploaded skill there.

If her organization ran the add-in in a third-party platform deployment, some earlier chats could stay unlisted even after a successful swap.